Picture two Claude API calls from one product. The first answers a customer who is watching the chat window, and the second scores yesterday's conversations for later review. The customer's call has to remain interactive, because a person needs the reply. Nobody is held up by the scoring call, so it can tolerate delivery any time in 24 hours at half the token price. That second call belongs in the Batch API.